Wen wants to trace everything that followed one slow request in Claude Code. She tries to group a metrics chart by prompt, but the field that she needs isn't on any metric.

Claude Code's OpenTelemetry export attaches six attributes only to events: `prompt.id`, `workspace.host_paths`, `workflow.run_id`, `workflow.name`, `agent_id` and `parent_agent_id`. They never appear on metrics because they would cause unbounded cardinality, meaning an unlimited number of distinct values.

Wen needs the events, which Claude Code sends through the logs exporter:

```bash
export CLAUDE_CODE_ENABLE_TELEMETRY=1
export OTEL_LOGS_EXPORTER=otlp
```

With her OTLP endpoint configured, she filters events on `prompt.id`, a UUID that correlates a user prompt with all subsequent events until Claude Code clears or replaces it. For desktop app work, `workspace.host_paths` gives the selected host workspace directories as a string array.